**MCP Python SDK: tools as decorated functions**

The official MCP Python SDK is a library for building Model Context Protocol (MCP) servers in Python. It lets a developer define each tool as an ordinary Python function, using a decorator, type hints and field descriptions. From those pieces the SDK automatically generates the tool schema that Claude can understand, so no JSON schema is written by hand. In version 1 of the SDK, the pattern looks like this:

```python
from mcp.server.fastmcp import FastMCP
from pydantic import Field

mcp = FastMCP("DocumentMCP", log_level="ERROR")
docs = {"plan.md": "The plan outlines the steps for the project's implementation."}

@mcp.tool(
    name="read_doc_contents",
    description="Read the contents of a document and return it as a string."
)
def read_document(
    doc_id: str = Field(description="Id of the document to read")
):
    return docs[doc_id]
```